A consultant is writing an internal guide for a client that plans to use Claude with Sumo Logic. She needs an accurate inventory of what the connection can call: how many functions there are and how they are organized.

The Sumo Logic plugin for Claude lists 20 tools. Nineteen carry a prefix followed by three underscores, as in `alerts___alertsSearch`, and they fall under six prefixes. There are two tools under `alerts`, four under `dashboards`, three under `discovery`, five under `insights`, one under `log-search` and four under `rules`. The single `log-search` tool is `log-search___runLogSearch`.

The twentieth tool belongs to none of those six groups:

```
x_amz_bedrock_agentcore_search
```

Her guide should count it separately, so that 19 grouped tools plus this one give the total of 20.